# The environment work queue in the Anthropic Python SDK (beta)

In the Anthropic Python SDK, an environment's work queue is handled under the beta namespace `client.beta.environments.work`. A work item comes back as a `BetaSelfHostedWork` object. The namespace has eight methods, and all of them call paths beneath `/v1/environments/{environment_id}/work`.

Three methods address the queue as a whole and take `environment_id` as their first positional argument:

- `list(environment_id, **params)` sends a GET to the base path and returns `SyncPageCursor[BetaSelfHostedWork]`.
- `poll(environment_id, **params)` sends a GET to `.../work/poll`. Its return type is `Optional[BetaSelfHostedWork]`, so the caller may receive `None`.
- `stats(environment_id)` sends a GET to `.../work/stats` and returns `BetaSelfHostedWorkQueueStats`.

The other five address one item. Each takes `work_id` first, and `environment_id` follows a bare `*` in the signature, which makes it keyword-only:

| Method | Request | Returns |
|---|---|---|
| `retrieve` | GET `.../work/{work_id}` | `BetaSelfHostedWork` |
| `update` | POST `.../work/{work_id}` | `BetaSelfHostedWork` |
| `ack` | POST `.../work/{work_id}/ack` | `BetaSelfHostedWork` |
| `stop` | POST `.../work/{work_id}/stop` | `BetaSelfHostedWork` |
| `heartbeat` | POST `.../work/{work_id}/heartbeat` | `BetaSelfHostedWorkHeartbeatResponse` |

Among these five, `heartbeat` alone has its own response type. `update`, `stop` and `heartbeat` accept extra `**params`, while `retrieve` and `ack` take only the two IDs.

```python
def inspect_queue(client, environment_id, work_id):
    stats = client.beta.environments.work.stats(environment_id)
    item = client.beta.environments.work.retrieve(
        work_id, environment_id=environment_id
    )
    return stats, item
```

The same split between item-level and collection-level signatures holds for session resources and session threads: the item's own ID leads and the parent ID is a keyword, except on collection methods, where the parent ID leads.